`POST /v1/sessions` is never the opening request in Claude Managed Agents (beta `managed-agents-2026-04-01`), because a session needs an agent that already exists. The agent is created with `POST /v1/agents`, which returns an ID such as `agent_abc123`. The session request then points at that ID in its `agent` field, for example `"agent": "agent_abc123"`. Creating the agent is a required first step, so the order is always agent, then session.